An error entry in AWS CloudTrail involving the key you supplied to Anthropic does not always signal a fault, as some of those errors are expected. More broadly, each operation Anthropic runs with your key can be recorded on your side, provided logging is on; in certain setups, enabling it is a prerequisite you handle. For customer-managed encryption keys (CMEK), the place holding that record is your cloud's audit log.